**A permission prompt that names a subagent**

When a prompt in the main Claude Code session identifies a particular subagent as the one requesting a tool call, Esc refuses just that call and does not stop the subagent. Such prompts come from background subagents, which is how Claude Code runs subagents by default. Some cases run in the foreground instead. There, prompts match those of the main conversation and appear right as each tool call occurs.